A DevOps engineer had scripted her own logic for answering Claude Code's tool permission requests, but she also wanted the script to handle the "always allow" choice rather than only approving or denying each request as it came. The feature involved is the `PermissionRequest` hook, added in Claude Code 2.0.45 (November 18, 2025) to automatically approve or deny tool permission requests with custom logic. Claude Code 2.0.54, released November 26, 2025, extended it: PermissionRequest hooks were enabled to process "always allow" suggestions and apply permission updates. On 2.0.54, her hook could act on an "always allow" suggestion and update permissions, which went beyond the approve-or-deny decision introduced eight days earlier.